**Cheaper, faster or hidden thinking when it can't be disabled**

Developers who try to disable thinking on an always-on Claude model may want lower cost, lower latency or no visible thinking text. The last of these is already the default, since always-on models omit the thinking text. For the first two, the Claude API offers no off switch on these models, so the approach is to choose a lower effort level. That setting is `output_config.effort`, and the value `low` keeps thinking to a minimum.